**A successful memory version response with null content**

You fetch a memory version from the Claude API's beta Retrieve a Memory Version endpoint, the request goes through, and yet `content`, `path`, `content_size_bytes`, and `content_sha256` are all `null`. This is how a redacted version is returned: as a success with those four values nulled, not as an error. Code that needs to tell redacted history entries apart from the others should read `redacted_at`.